A tooling engineer labels each sandboxed job with a long description in her own language followed by a random suffix. She grants one job access to an extra host, sees no error, and watches the connection get refused anyway.

Two rules of Anthropic Sandbox Runtime (srt) apply to the id under which `registerCommandNetworkLists` stores a per-command network allow list. First, as with every attribution key in srt, only the first 100 characters of an id take part, so randomness placed after that point does not count. Second, ids should be ASCII. The id travels in the proxy username, which holds 255 bytes, and a list under a non-ASCII id whose encoded form does not fit there registers but never applies.

A short random ASCII id avoids both problems:

```typescript
import { randomBytes } from 'node:crypto'

const commandId = randomBytes(16).toString('base64url')
```